# The Ralph Wiggum Technique and the Ralph Loop Plugin

Ralph Loop is a plugin for Claude Code, kept under `plugins/ralph-loop` in Anthropic's GitHub repository anthropics/claude-plugins-official. It implements the Ralph Wiggum technique, an iterative development methodology built on continuous AI loops. Geoffrey Huntley pioneered the technique.

## The idea in three lines of Bash

The plugin's help command presents the core concept as a shell loop:

```bash
while :; do
  cat PROMPT.md | claude-code --continue
done
```

On every pass, the loop reads the prompt file `PROMPT.md` and hands its contents to Claude, so Claude receives the same prompt again and again.

## What "self-referential" means

The loop is called self-referential, and the word has a narrow meaning in Ralph Loop. Claude's output is not fed back as its next input, and Claude does not talk to itself. The reference to earlier work runs through the project: what Claude produced persists in files, and Claude sees that work in the files and in the git history. Because the prompt repeats while the files accumulate changes, each iteration can see earlier attempts and build incrementally toward the goal.

## Predictable failure

According to the help command, the technique is described as "deterministically bad in an undeterministic world". The phrase refers to the technique's failures being predictable. That predictability is what enables systematic improvement through prompt tuning, meaning adjustment of the prompt that the loop repeats.